Sensitive data is filtered or obfuscated, and the personal data that appears in Claude's outputs is kept to a minimum, through two different lines of work at Anthropic. Reducing personal data in outputs is helped by research in post-training techniques. The filtering and obfuscation rely on tools and processes derived from Anthropic's work on privacy-preserving analysis tools. Users on consumer plans such as Free, Pro and Max are told of both safeguards in Anthropic's explanation of training.